**I'm building one collector that pulls the Claude Compliance API Activity Feed for several accounts. Can it use a single auth method?**

Only if all the accounts are the same type, because the credential follows the kind of organization:

| Organization | Activity Feed credential |
| --- | --- |
| Claude Enterprise | Compliance Access Key |
| Standalone Claude Console organization on the Claude API | Console Admin API key |
| Claude Platform on AWS | AWS credentials, with the `ListComplianceActivities` IAM action on the calling principal |
| Claude Models on Google Cloud (Anthropic managed) | Google Cloud credentials |

For the AWS and Google Cloud cases you create neither Anthropic key. A collector that spans these account types needs a separate authentication path for each.